**`client.beta.organization.webhooks.create()` in the Python SDK**

`client.beta.organization.webhooks.create()` registers an organization webhook endpoint (Claude API, beta), a URL where Anthropic sends events about your organization. It returns the new endpoint together with its `signing_secret`.

```python
import anthropic

client = anthropic.Anthropic()

endpoint = client.beta.organization.webhooks.create(
    url="https://example.com/anthropic-webhooks",
    name="Enforcement actions",
    enabled_events=[
        "user_profile.enforcement_action_opened",
        "user_profile.enforcement_action_resolved",
    ],
)

print(endpoint.id)
```

These two user profile types can be registered, but Anthropic doesn't send them. List types such as `external_key.failed` and `external_key.recovered` to receive other events.